Marcos runs the front end for an online fitness studio and wants a button that turns on written captions during live classes. In the Zoom Video SDK for Web, he first needs the transcription client, which is fetched from the main `client` object after joining the session. Starting transcription is then an awaited call. The live transcription guide in the Zoom plugin for Claude wraps that call in try/catch so that a failure gets logged and handled:

```javascript
const transcriptionClient = client.getLiveTranscriptionClient();

try {
  await transcriptionClient.startLiveTranscription();
  console.log('Live transcription started');
} catch (error) {
  console.error('Failed to start transcription:', error);
}
```

The order matters: Marcos calls `getLiveTranscriptionClient()` only once the participant has joined, and then calls `startLiveTranscription()` on the object it returns.